To defend against interception of an authorization code during OAuth, a Zoom App works with a pair of values. One, the `code_verifier`, stays in the session on the server and is never sent to the frontend. The other, the code challenge, is handed to the frontend or placed in the OAuth redirect URL. This technique is PKCE, short for Proof Key for Code Exchange, and the partner-built Zoom plugin's Zoom Apps security guide says every Zoom Apps OAuth flow should use it.